**Q: If I just tell `/claude-api latency-optimize` "make my Claude app faster" without any numbers, what is it aiming at?**

It aims at the typical wait and sets no numeric target. The typical wait is the median, or p50: the middle request, with half faster and half slower. The workflow states this default as an assumption and carries on.

That default changes when you speak of slow outliers, a deadline or a target. You can also choose another percentile when it asks which requests matter: p90 is the slowest 1 in 10, and p99 is the slowest 1 in 100. A numeric target can go in the free-text answer to its restriction questions.